Daniel is a platform engineer at a logistics company whose teams reach Claude through Microsoft's cloud rather than calling Anthropic directly. A colleague has asked whether the speed option for Claude Opus 5.5 is available on their side too.

According to Anthropic's changelog, it is, with one condition. When fast mode for Claude Opus 5.5 left research preview, it also reached Claude in Microsoft Foundry, for deployments hosted on Azure. Daniel's first step is to confirm that the company's Foundry deployment is hosted on Azure, since that is the case the announcement covers. The illustration that accompanies the announcement shows a Foundry JSON body using `claude-opus-5-5-fast`.

The Foundry availability named in the announcement is for Opus 5.5 fast mode. On Claude Opus 5 and Claude Opus 4.8, fast mode stayed a research preview when this change shipped.